To report abuse, harassment or other unacceptable behavior in the Claude Code Action community, a person can write to the community leaders who handle enforcement. According to the Code of Conduct in Anthropic's anthropics/claude-code-action repository, every complaint will receive a prompt and fair review and investigation, and each community leader must respect the reporter's privacy and security. The email address for such reports is claude-code-action-coc@anthropic.com.